# Test plan: fixtures for code that reads the Claude Models API

A module that interprets Models API entries (the per-model records from `models/list`) needs fixtures for the cases where a shortcut gives the wrong answer. Five fixtures cover them.

**Fixture 1: Claude Sonnet 5.5.** Set `thinking.types.disabled.supported` to `false` and `thinking.types.between_tools.supported` to `true`, as the API reports for this model. The module must not send `thinking: {type: "disabled"}`, which turns thinking off and gets a 400 error here. It may offer `thinking: {type: "between_tools"}`, which turns off up-front thinking.

**Fixture 2: a model without thinking.** Such a model reports `thinking.types.disabled.supported` as `true`. Assert that the module does not label it "thinking-capable" on the strength of that flag.

**Fixture 3: accepted setting, rejected request.** Mock a `true` thinking flag followed by a rejection. This happens when the effort level is one that the model doesn't allow with the chosen setting, for either `"disabled"` or `"between_tools"`. The module should surface the error.

**Fixture 4: Claude Haiku 4.5.** Use `server_tools.code_execution.supported: true` with top-level `code_execution.supported: false`. The first flag means some version of the code execution tool is accepted. The second governs programmatic tool calling, where code running in that tool calls the request's other tools. Assert that the tool is offered and programmatic tool calling is not.

**Fixture 5: the `line` field.** This field names the model's line. Feed in Claude Opus 4.5 and Claude Opus 4.6, which both report `opus`, and expect one group. Then add an entry with `line: null` and one with an unfamiliar value, since Anthropic might add lines. Neither may raise an exception, and scrambling the `id` strings must not change the grouping.